Priya coordinates projects at a design agency. Her team's task tracker lives in the cloud, and she wants colleagues to sign in through their browser instead of installing anything or pasting keys into a file.

The mcp-integration skill in the plugin-dev plugin, published in anthropics/claude-plugins-official, matches this need to the SSE (Server-Sent Events) type of Model Context Protocol (MCP) server. Its quick reference says that SSE runs over HTTP transport, suits hosted services and cloud APIs best, and uses OAuth for authentication.

The skill explains that Claude Code handles the OAuth flow automatically: the user authenticates in the browser on first use, and Claude Code manages the tokens. No local installation is needed. The plugin's entry holds only a type and an address:

```json
{
  "hosted-service": {
    "type": "sse",
    "url": "https://mcp.example.com/sse"
  }
}
```